**What's on the Capabilities page, exactly?**

*I just inherited admin duties for our Claude Console organization. We want web search left running but linked images and PDFs off. Can those be set independently?*

Yes, they're distinct controls. The **Capabilities** page in the Claude Console has one setting named **Allow images and PDFs by URL**, and apart from it there are separate settings for web search, web fetch, and the MCP connector. You can turn off the URL-media setting and leave the web search setting as it is.

The URL-media setting is on by default, can take up to an hour to apply after a change, and is available only on the Claude API, Claude Platform on AWS, and Claude Models on Google Cloud (Anthropic managed).